The `zoom-video-sdk-ios` skill is one of the skills in the partner-built Zoom plugin, a Claude plugin kept in Anthropic's `knowledge-work-plugins` GitHub repository. Its subject is the Zoom Video SDK as used in native iOS apps. According to its description, the skill applies when someone is building a custom iOS video session and wants full control over the user interface, authenticates sessions with tokens, and handles media and participants through event-driven flows.